**Three services, three effort curves: a comparison on the Claude API**

A company runs three hypothetical services on the same Claude model, one that exposes `output_config.effort`, the setting that scales thinking and tool-call depth. Effort is among the cost levers that exchange capability for lower spend, so each team tests it on its own eval (a scored set of sample tasks) and alters nothing else during the test. Each plots pass rate and cost by effort level.

| Service | What the sweep shows | Shape | Reading |
|---|---|---|---|
| Meeting summaries | Outcomes hold at the lower level | Flat | The lower setting does the job |
| Database migrations | Many tasks fail at the lower level | Steep | The higher setting is earning its cost |
| Help-desk assistant | A subset of tasks flips | Mixed | Name the tasks that flipped |

The summaries team lowers effort. The migrations team keeps the higher setting and can now justify it with a measurement.

The help-desk team has more to decide. Its flipped tasks point to two targeted levers. If a checker or validator can detect failures, the team can run everything low and re-run only the failures at higher effort. Alternatively, it can keep routine user turns at the lower setting and raise effort for hard ones, using the per-message form of effort, which keeps the cached prefix where that form is accepted. Either lever goes back through the eval, one at a time.

No team could have borrowed another's answer, because a curve is specific to both workload and model. Each keeps its sample and outcome check, and sweeps again after a model migration, a major prompt change or a workload shift.